A quick web lookup on whether an invention already exists can be mistaken for a prior-art search, when it is merely a credibility check. Claude is therefore told to label any such novelty check openly, in words such as "this is not a prior-art search, it's context for the screen," and to flag the finding as `[web — verify]`. Conducting an actual prior-art search inside the skill is prohibited. The rule is one of the guardrails in the invention-intake skill of Anthropic's claude-for-legal ip-legal plugin.